**Q: How do I see which service accounts belong to one of my workspaces through the Claude API?**

Call the List Service Account Workspace Members endpoint, putting the workspace's ID in the path:

```
GET /v1/organizations/workspaces/{workspace_id}/service_accounts
```

The request must be authenticated with an OAuth access token that carries the `org:admin` scope. Admin API keys are not accepted on this endpoint, so holding one is not enough to list the members. You can obtain a suitable token by running `ant auth login --scope org:admin`, or through a workload identity federation rule.